An IT administrator at an engineering consultancy runs one of the firm's three Claude organizations. He wants to bring company-wide login settings under one roof and asks who has to act, and in what order.

Setting up Claude's centralized management begins with a check. When Anthropic launched the beta on November 5, 2026, not every parent organization or organization was eligible, so it advised reading the setup guide before starting. The parent organization represents a company across its Claude Enterprise and Claude Platform organizations.

Two steps follow:

1. An eligible admin of any organization under the parent goes to admin.claude.com and proposes the parent organization admins.
2. Eligible admins of any remaining organizations approve.

If he is an eligible admin, he can make the proposal himself. Eligible admins of the other two organizations then approve it.